An explicit `ANTHROPIC_PROFILE` is tier 3 in the Anthropic SDK's five-tier order for resolving Claude API credentials, which puts it above the Workload Identity Federation environment variables at tier 4. The implicit active profile is a separate entry at tier 5 and applies only when no earlier source yields a credential. Constructor arguments (tier 1) and `ANTHROPIC_API_KEY` / `ANTHROPIC_AUTH_TOKEN` (tier 2) rank above all three.